A webhook handler that needs to know which resource an event concerns can read an ID field named for that resource. For a session, the field in the event data is `session_id`. The Anthropic TypeScript SDK added these named resource IDs on 2026-12-14, in version 1.21.0, and the same release marked the generic `data.id` as deprecated.